**Q: I have Anthropic's Go SDK noted down as MIT-licensed in our dependency list. Is that still correct?**

Only for part of its history. The Anthropic SDK for Go (repository `anthropics/anthropic-sdk-go`) is licensed under the Apache License, Version 2.0, after a change from the MIT License. Two things keep the MIT License: versions of the SDK that were released before the change, and third-party contributions that were merged before the change. Your note is therefore right if you depend on a release from before the switch. For a release made after it, list Apache 2.0, and bear in mind that the earlier third-party contributions remain under MIT.